The settings tag of the Zoom Calendar API has three operations on the authenticated user's calendar settings, as inventoried by the partner-built Zoom plugin in anthropics/knowledge-work-plugins. `Listsettings` lists all of them. `Getsetting` reads one specified setting and `Patchsetting` patches it, both on the path ending in `{settingId}`.

```
GET   /calendars/users/{userIdentifier}/settings               Listsettings
GET   /calendars/users/{userIdentifier}/settings/{settingId}   Getsetting
PATCH /calendars/users/{userIdentifier}/settings/{settingId}   Patchsetting
```